A company runs a no-code chatbot builder that serves Claude to its own end users, mostly small shop owners. Its platform engineer wants a record of any time Anthropic staff view those conversations, and plans to ask for the feature as a direct API customer would.

That route is closed for this kind of deployment. Access Transparency, which writes `anthropic_access` events to the Compliance API Activity Feed when Anthropic personnel view covered content, is not available on request for platform deployments that serve Claude to their own end users.

Another path exists: attaching a customer-managed encryption key (CMEK) can turn Access Transparency on. A platform that offers Enterprise Frontier Safeguards to its customers should consult the separate guidance on when and where Access Transparency turns on. The engineer can contact the company's Anthropic account representative to discuss the use case.